**Background and foreground subagents in the desktop app and VS Code**

Tomasz, a data analyst, uses Claude Code in VS Code at work and in the terminal at home. In VS Code, work that Claude handed to subagents sometimes ran in the background and sometimes did not, while the terminal always used the background. He wonders whether the two now match.

For the main conversation, they do as of Claude Code 2.1.302. That release changed the desktop app and VS Code to always run the main conversation's subagents in the background, as the terminal does, rather than let Claude choose.

A second rule covers the next level down. When a subagent makes its own Agent calls in `claude -p`, the Agent SDK, the desktop app or VS Code, those calls run in the foreground by default from 2.1.302.